**An action runs but its component never appears**

If an action in the email agent demo from anthropics/claude-agent-sdk-demos returns a component and nothing shows on screen, compare the `componentId` in the action's result with the key used at registration, since the two must match. Open the browser console as well and read any errors there. The remaining check is whether the component was ever added to the frontend's registry:

```typescript
const componentRegistry = {
  'my_component': MyComponent,
  'task_board': TaskBoard,
};
```

That mapping from IDs to React components lives in `client/components/custom/ComponentRegistry.ts`.